If commands are unexpectedly restricted or startup stops, one possible cause is an invalid value in a managed `sandbox` setting. These values used to be ignored, but since version 2.1.283 of Claude Code they are not. Running `claude doctor` lists most such values. The changelog entry for Claude Code 2.1.345 marks this behavior as breaking.